# Worked example: logging a demo with the Common Room call-prep skill

Suppose a seller using the Common Room plugin for Claude finishes a product demo with two people from a prospect and one teammate, then types "log my call with [company]". The call-prep skill directs the work as follows.

**Finding a record of the call.** The first choice is the transcript or call analysis from a `~~conversation intelligence` connector (Zoom, Gong), if one is connected. Second is call recording activity in Common Room, and third is the seller's notes. With none of these, Claude asks for notes; it must never infer what happened from the calendar entry alone. In this example a transcript exists.

**Matching people.** The two prospect attendees are looked up by email with commonroom_list_objects. One is not found, so Claude offers to save that person with commonroom_create_object. The teammate is skipped, because activities are logged only on external attendees.

**Extracting the content.** Each item gets a quote or timestamp: the meeting type, each attendee's role (only where the transcript shows it), product feedback and feature requests, objections, commitments with owners and dates, and the next meeting if one was booked.

**Proposing activities.** Because the meeting was a demo, attendance is proposed as UserInputAttendedDemoAdded; any other meeting would use UserInputAttendedMeetingAdded. A feature request raised in the demo maps to UserInputSubmittedFeatureRequestAdded, product feedback to UserInputProvidedProductFeedbackAdded, and a booked next meeting to UserInputBookedMeetingAdded. Activities are created with commonroom_create_object, with a body of one or two sentences from the transcript and occurredAt set to the meeting time. They remain proposals until the seller approves them.